`IZoomVideoSDK` is the root object of the Zoom Video SDK for Windows, according to the singleton hierarchy guide in the video-sdk skill of the Zoom plugin, a partner-built plugin in Anthropic's knowledge-work-plugins repository. Its counterpart in the Zoom Video SDK for Web is the `VideoClient`, which a developer obtains by calling `ZoomVideo.createClient()`. The guide also compares how deep each object tree goes: the Windows hierarchy reaches 5 levels at most, and the Web hierarchy reaches 4 levels at most.